An `"except"` filter on `client_tool_results` stops chosen client-side tools from supplying URLs to the Claude API's web fetch tool. It matters because client-side results count as a URL origin by default, even when they repeat text Claude produced. A tool that runs Claude's code returns whatever the code prints, which can include a URL Claude inserted. This definition excludes a client tool named `run_code`, which must also be in the request's `tools` array:

```json
{
  "type": "web_fetch_20260318",
  "name": "web_fetch",
  "url_sources": {
    "client_tool_results": {
      "type": "except",
      "tools": [{ "type": "tool_reference", "name": "run_code" }]
    }
  }
}
```